Devon synced a GitHub repository of instructions for Claude without errors, yet Claude in the finance channel still doesn't follow the month-end process he wrote.

Syncing a plugin marketplace doesn't place its plugins in a Claude Tag bundle. A plugin packages one or more skills, and it isn't in a bundle until an admin adds it. On the bundle's page, under **Claude's access** at `claude.ai/admin-settings/claude-tag`, Devon selects **Add**, then **Plugin**, and picks each plugin from the new marketplace. The bundle's plugins then apply wherever the bundle applies, so he should use a bundle that covers the finance channel. To confirm, he checks the bundle's **What's in it** table, where the repository and plugins appear with **Repository** or **Plugin** as each row's type.